`credential_expires_at`, a field on result messages, was extended in version 0.3.347 of the Claude Agent SDK for TypeScript to also cover an Enterprise Admin Console sign-in. It gives whichever comes first, the end of that sign-in or the end of the login, so the value can be earlier than the login's own end.